Changing whether Claude asks before acting in a Claude Code session, from a phone or a browser, begins at the prompt box's **+** button. In the Claude mobile app, the next tap is the **Permission** row, which may be tucked behind **More**. On claude.ai/code, the next click is **Permission mode**; where the **+** menu doesn't include it, the mode dropdown in the prompt box does the same job.